**Can I keep fine-grained tool streaming once I add a toolset on Claude Haiku 5.5?**

*My custom tools stream their inputs thanks to a beta header. Next sprint we add `computer_toolset_20260801`. Anything to change first?*

Yes, remove the header before the toolset goes in. A request to Claude Haiku 5.5 that sends `fine-grained-tool-streaming-2025-05-14` together with a toolset entry returns a 400 error. You can still have fine-grained streaming for your own tools. The setting moves from the header to the tool definitions, so add this to each user-defined tool that needs it:

```json
"eager_input_streaming": true
```

Go through your tools one at a time, since the setting is made per user-defined tool.